Samuel, a cloud engineer, hid only his AWS secret key from Claude Code's sandboxed commands, reasoning that the key ID could stay visible. His team stores the two under custom variable names. Afterward, the AWS calls that Claude ran failed.

Masking only the secret key makes requests fail at AWS. The sandbox proxy has to re-sign SigV4 requests, and for that it needs the masked variables grouped into one credential. The Claude Code setting `sandbox.credentials.awsPairs` does the grouping, and it can go only in user or managed settings. Samuel masks both whole values and pairs them:

```json
{
  "sandbox": {
    "credentials": {
      "envVars": [
        { "name": "MY_KEY_ID", "mode": "mask" },
        { "name": "MY_SECRET_KEY", "mode": "mask" }
      ],
      "awsPairs": [
        { "accessKeyIdVar": "MY_KEY_ID", "secretAccessKeyVar": "MY_SECRET_KEY" }
      ]
    }
  }
}
```

Masking also needs `sandbox.network.tlsTerminate`, because substitution runs only through the proxy.